**How to register an Amazon S3 bucket as External Storage with the Claude API**

External Storage is a bucket in your organization's own cloud account. Anthropic writes inference data to it from each Workspace that has it attached. You register a bucket with Create External Storage, a beta endpoint that requires `efs-2026-10-01` in the `anthropic-beta` header.

1. Collect the 12-digit ID of the AWS account that owns the bucket, the bucket name without `s3://`, and the bucket's region.

2. Send the request with your API key as a Bearer token. The `user_profile_id` field is optional, and it can't be changed later.

```bash
curl https://api.anthropic.com/v1/organizations/external_storage \
    -H 'Content-Type: application/json' \
    -H 'anthropic-version: 2026-10-21' \
    -H 'anthropic-beta: efs-2026-10-01' \
    -H "Authorization: Bearer $ANTHROPIC_API_KEY" \
    -d '{
          "provider_config": {
            "account_id": "111122223333",
            "bucket_name": "acme-safety-retention",
            "region": "us-east-1",
            "type": "aws"
          },
          "user_profile_id": "uprof_01SDCCSbTxrXDpWc1phhtcfK"
        }'
```

3. Check for HTTP 200. The response is an object with `"type": "external_storage"` and an `id` such as `estrg_01SDCCSbTxrXDpWc1phhtcfK`. It also carries `created_at`, `updated_at`, `display_name`, `provider_config`, `setup_template_version` and `user_profile_id`. Its status is `{"type": "pending_configuration"}`, because the bucket is verified only when the storage is activated.

4. If the call fails, read `error.details.error_code` in the response body for the code specific to this endpoint. The general HTTP errors that any method can return are also possible.

5. An HTTP 409 with `storage_already_registered` means that your organization has already registered this bucket and has not deleted that registration. List the organization's External Storage to locate the existing entry.